The audit-support skill in Anthropic's finance plugin sets SOX test sample sizes for high-frequency controls at three risk levels. Daily controls, with an expected population of about 250, get 20 items at low risk, 30 at moderate risk and 40 at high risk. Per-transaction controls with a small population (under 250) get the same 20, 30 and 40. Per-transaction controls with a large population (250 or more) get 25, 40 and 60.